**Q: My script read a null for a plugin's session count in Claude's Analytics API. Am I right that null there isn't the same as zero sessions?**

You are right. In the Claude organization Analytics API, `distinct_session_plugin_used_count` is typed as number or null, and it is null on aggregated rows where a distinct count cannot be computed.

The field appears in two objects, each describing a single plugin on a given day. In `AnalyticsPluginClaudeCodeMetrics` it is the number of distinct Claude Code sessions in which the plugin was invoked. In `AnalyticsPluginCoworkMetrics` it is the number of distinct Cowork sessions in which the plugin was invoked. A script should handle null as an unavailable count.